An insurance-quote comparison service runs one codebase against three models: Claude Fable 5.1 for complex policies, Claude Sonnet 4.6 for routine ones and Claude Haiku 4.5 for quick lookups. The team wants earlier reasoning handled the same way on all three.

Left alone, it isn't. Without the `clear_thinking_20251015` strategy in a request, all Fable and Mythos models keep all prior thinking, as do Claude Opus 4.5 and later, Claude Sonnet 4.6 and later, and Claude Haiku 5.5 and later. Claude Haiku 4.5 keeps thinking only for the turn in progress, so two of the three models retain old `thinking` blocks and one does not.

Code that runs across multiple model classes should include thinking block clearing (`clear_thinking_20251015`) and set `keep` explicitly instead of relying on the per-model default. The strategy belongs to context editing, a beta enabled with the header `context-management-2025-06-27`.